**The code lives on the company's own GitHub instance**

A platform engineer at a robotics manufacturer keeps all firmware on GitHub Enterprise Server, not on github.com. She wants Claude Desktop, deployed on third-party inference, to read those repositories, and she wants to switch off whole groups of tools.

Both wishes point to the local GitHub connector, the copy of github-mcp-server that is bundled in the app and runs on the user's device. It supports GitHub Enterprise Server when the entry sets `host`. The remote connector, which GitHub hosts, works with github.com only.

The controls differ too. The remote connector limits tools only through per-tool `toolPolicy`, while the local one adds `toolsets` (which tool groups to enable) and `readOnly` (read tools only).

```json
{
  "name": "GitHub",
  "server": "github",
  "host": "https://github.example.com",
  "toolsets": "context,repos,issues,pull_requests",
  "readOnly": true
}
```

This entry has no `clientId`, which needs Claude Desktop 20.10192.0 or later.